**Q: I'm in-house and have never set up matters. Am I right that I can ignore matter workspaces when using worker-classification?**

Yes, by default. The worker-classification skill in Anthropic's claude-for-legal employment-legal plugin checks `## Matter workspaces` in the practice-level CLAUDE.md. When `Enabled` is `✗`, the default for in-house users, it uses practice-level context. If workspaces are enabled and no matter is active, it asks the user to say `practice-level` or run:

```
/employment-legal:matter-workspace switch <slug>
```

It loads the active matter's `matter.md` for matter-specific context and overrides, and writes outputs to this folder:

```
~/.claude/plugins/config/claude-for-legal/employment-legal/matters/<matter-slug>/
```

The skill also tells Claude never to read another matter's files unless `Cross-matter context` is `on`.